`inline_agents` and `predefined_agents` should travel with a member of a `multiagent_20261001` block whenever a Claude Managed Agents (beta) `agents.update()` changes that member's `type` from `disabled` to `enabled`. The usual merge, in which omitted keys keep their stored values, doesn't cover this case. A member sent with a `type` other than the stored one is replaced whole, so the request defines the member in full and needs to include both keys.